# Design note: names and paths for skills shipped in a Claude Code plugin

**Folder names.** Claude Code refuses command names and frontmatter `name` values that hold characters such as `<` or `>`, control characters, zero-width spaces, text-direction characters, private-use or unassigned characters (icon-font glyphs, for example), and blanks other than one plain space between words. A no-break space, a double space, and a leading or trailing space all count as such blanks. A name like that is the thing to check when an entry is absent from the `/` menu.

Ordinarily, a skill or custom command whose directory or file name is refused doesn't load until it is renamed. Plugin skill folders are the exception. A folder in the plugin's `skills/` directory, or in the manifest's `skills` paths, still loads, and the characters become hyphens in the command name. Users must type the hyphenated command.

**File locations.** Two variables are substituted only in plugin skills:

- `${CLAUDE_PLUGIN_ROOT}` is the installation directory. We use it for files bundled anywhere in the plugin, including resources shared between skills.
- `${CLAUDE_PLUGIN_DATA}` is the persistent data directory and survives plugin updates. We keep installed dependencies, generated files and caches there.

**Running bundled scripts.** To let a skill run its script without a permission prompt, we write the same variable in the `allowed-tools` Bash rule and in the body, so the rule matches the exact command:

```yaml
---
name: render-chart
description: Render a chart from a CSV file
allowed-tools: Bash("${CLAUDE_SKILL_DIR}/scripts/render.sh" *)
---

Run `"${CLAUDE_SKILL_DIR}/scripts/render.sh" <csv-file>` to render the chart.
```